**Where do tool permissions show up on a session thread?**

*Auditing a Managed Agents setup. If I retrieve a thread from the Claude API, can I see the agent's tool settings and what identity it runs under?*

Both appear under `agent` in the example response for the beta Get Session Thread endpoint. The `tools` array there has one entry:

```json
{
  "configs": [],
  "default_config": {
    "enabled": true,
    "permission_policy": { "type": "always_ask" }
  },
  "type": "agent_toolset_20260401"
}
```

The entry's type is `agent_toolset_20260401`. Its `configs` list is empty in the sample, and its `default_config` sets `enabled` to `true` with a `permission_policy` of type `always_ask`. For identity, look at `agent.execution_identity`, which in the same example is `{"type": "service_account"}`. These are the sample agent's values.